The compliance-check skill in Anthropic's Legal Productivity Plugin covers Brazil's LGPD in its table of response timelines for data subject requests, which are individuals' requests concerning their personal data. According to the skill, LGPD requires a substantive response within 15 days and allows only limited extensions. It lists the initial acknowledgment deadline as not specified. The skill says compliance assessments should be reviewed by qualified legal professionals.